**`budget_reached` can't be cleared with an event**

`budget_reached` marks a Claude Managed Agents (beta) session that paused because its tracked list cost reached the session budget; it arrives as the `stop_reason.type` of a `session.status_idle` event. Sending events, `user.message` included, does not resume the session. Two changes do: setting the budget to a value above the list cost already consumed, or removing the budget. After either one, the paused work picks up automatically. Budget amounts are in cents, so "500" is $5.